**What do I put in the answer key for human graders when the question has many good answers?**

Give them instructions on what to look for in the model's output. In an eval, the "golden answer" is the reference that Claude's output is compared to. For open-ended questions graded by people, the Claude Cookbook recipe "Building evals" (March 3, 2024) says that such instructions are the best golden answer.

Each golden answer in that example describes what a correct answer does. The shortest one reads: "A correct answer states that the Kansas City Chiefs defeated the San Francisco 49ers." A longer one, for a workout request, lists the exercises that must appear, the ones that may appear and the ones that may not. The grader checks Claude's free-form reply against that description.